Sorting questions from residents ("Is a pizza box recyclable?") are answered by a waste hauler's Claude-powered text line. The developer has a new service account key to succeed the legacy workspace key. He updates the web server's settings and considers the job finished, forgetting the worker process that drafts weekly pickup reminders.

Deploying a personal or service account key means replacing the old key wherever the integration reads it. The usual places are the `ANTHROPIC_API_KEY` environment variable and an entry in a secrets manager. In the Python SDK, the two look like this:

```python
client = Anthropic()  # reads ANTHROPIC_API_KEY
# Or pass a key that you load from a secrets manager:
# client = Anthropic(api_key=key_from_your_secrets_manager)
```

He checks both processes for both patterns. If the new key is scoped to the organization, each Claude API request also needs the `anthropic-workspace-id` header.